For luxury property listings, a real-estate agency's translation tool is meant to work as hard as possible while answering with no reasoning step. The developer, using Claude Opus 5 through the TypeScript SDK, writes both wishes into the request and gets a 400:

```typescript
thinking: { type: "disabled" },
output_config: { effort: "max" },
```

The Claude API limits this pairing on Claude Opus 5. Turning extended thinking off with `{ type: "disabled" }` is accepted only when effort is `high` or lower; with `xhigh` or `max` the request fails. One of the two settings has to give. Keeping thinking off means lowering effort:

```typescript
thinking: { type: "disabled" },
output_config: { effort: "high" },
```

Keeping `max` means omitting `thinking`, which runs adaptive thinking on Claude Opus 5. On Claude Opus 5.6, Claude Sonnet 5.6 and Claude Opus 5.5, `disabled` fails at every effort.